# Decision guide: three choices when deploying Claude for Microsoft 365 in Claude for Government

Claude for Microsoft 365, the Office add-in for Excel, Word, and PowerPoint, is in early access in Claude for Government. A Microsoft 365 administrator deploys it with a manifest, the XML file `manifest-fedstart.xml` downloaded from the agency's Claude for Government host. Three decisions come up in the Microsoft 365 admin center.

**Which admin center page?**

| Situation | Where to go |
|---|---|
| Tenant is in GCC, GCC High, or DoD | **Settings > Add-ins** (Microsoft's Centralized Deployment) |
| Admin center shows **Integrated apps** instead | **Settings > Integrated apps**, then **Upload custom apps**, with **Office Add-in** as the app type |

Government tenants take the first route because Microsoft's government clouds have no **Integrated apps** page.

**Saved file or web address?**

Upload the saved file, whichever page you use. An uploaded file means that Microsoft's service has no need to reach your Claude for Government host, which is why it is preferred over typing in the manifest's address.

**Who receives the add-in first?**

In the Add-ins route, the **Configure add-in** page offers three audiences:

- **Just me** deploys to your own account.
- **Specific users/groups** deploys to the people or groups you name.
- **Everyone** is the widest choice.

For a first deployment, consider **Just me** or a small group under **Specific users/groups**. A narrow start lets you check that the add-in works on a representative device before more people receive it.